A site reliability engineer at a game studio asked the Claude API for a workspace's limits ten at a time, and his report is now missing groups. He tried sending `page=2` for the rest, on the guess that pages are numbered.

Paging on List Workspace Rate Limits, a beta endpoint of the Claude API, works with a cursor instead. When the `limit` query parameter truncates the result, the response carries a string in `next_page`. That string is opaque, so it is passed back unchanged as the `page` query parameter, not computed or parsed. With the cursor stored in `$NEXT_PAGE`:

```bash
curl -G https://api.anthropic.com/v1/organizations/workspaces/$WORKSPACE_ID/rate_limits \
    --data-urlencode "limit=10" \
    --data-urlencode "page=$NEXT_PAGE" \
    -H 'anthropic-version: 2026-10-21' \
    -H "Authorization: Bearer $ANTHROPIC_API_KEY"
```

He repeats this until `next_page` is `null`, which means no entries remain. Omitting `limit` avoids the loop, since every matching entry then comes in one page.